**Reusing an instruction by typing `/name`**

Typing a slash and a name in the Claude Code prompt, as in `/model`, `/compact`, or `/clear`, invokes a reusable instruction. Claude Code calls these commands, and the three just named are built-in ones that control the session. Additional commands come from two places: files you write in `.claude/commands/`, and plugins you install. If the instruction has multiple steps, the recommended way to package it is as a skill.